The `ingest` and `read` IAM roles belong to Enterprise Frontier Safeguards (beta) customer-owned storage on Amazon S3, where a workspace's Sealed Safety Data is kept in the customer's bucket. Anthropic uses `ingest` to write that data under `slab/` and `media/`, and the role holds `kms:GenerateDataKey` and `kms:Decrypt` on the bucket's KMS key. The `read` role reads under `slab/`, `media/`, and `slab-manifest/` and lists those three prefixes. Its only permission on the key is `kms:Decrypt`.